**Model names on Amazon Bedrock**

*I figured model strings are identical everywhere, so I'm passing `claude-opus-5-5` to the PHP Bedrock client. Is that right?*

Not on Amazon Bedrock. Model IDs there carry an `anthropic.` prefix, so Claude Opus 5.5 is written `anthropic.claude-opus-5-5`. With `MantleClient`, the Bedrock client in the Anthropic PHP SDK, a request looks like this:

```php
use Anthropic\Bedrock\MantleClient;

$client = new MantleClient(awsRegion: 'us-east-1');

$message = $client->messages->create(
    model: 'anthropic.claude-opus-5-5',
    maxTokens: 16000,
    messages: [
        ['role' => 'user', 'content' => 'Name three rivers in Spain.'],
    ],
);
```

When porting code to Bedrock, add the prefix to each model string you send.